A support lead named Tobias has Claude working in four channels: one for customer escalations, one for refunds, one for shift planning and one for general chat. He wants to take stock of how well his team works with Claude, but averaging across all four gives him vague answers, since each channel runs differently.

The team-habits checklist in the Claude Academy course "Introduction to Claude Tag" avoids that problem by being filled out for one channel at a time. The recommended choice is the channel where the team hands Claude the most work. For Tobias, that is escalations, so he answers every row with escalations in mind, ticking only what he and his colleagues already do with Claude in that particular channel.